**Five mistaken beliefs about Claude Managed Agents in Ruby, corrected**

*"The model and prompt are normally chosen on the session."* Their home is the agent, the reusable object made by `client.beta.agents.create`. In the `anthropic` Ruby gem, `model`, `system_` (the system prompt) and `tools` are all set there, and a session refers to the agent.

*"Trying a different system prompt once means building another agent."* A session can replace the agent's `model`, `system_` or `tools` for itself. To do so, give `client.beta.sessions.create` the `agent_with_overrides` form of its `agent` parameter. The replacement holds for that session alone.

*"An agent disappears when its session ends, so each request should make a new one."* Agents persist. Create the agent one time during setup, save the ID that comes back, and hand that ID to each `client.beta.sessions.create` call afterward. A production request handler should contain no `agents.create` call.

*"After `ant auth login`, the Ruby client keeps me signed in."* The argument-free constructor does accept an `ant auth login` profile as a credential, alongside `ANTHROPIC_API_KEY` and `ANTHROPIC_AUTH_TOKEN`:

```ruby
require "anthropic"

client = Anthropic::Client.new
```

Using the profile is different from refreshing it. Through at least version 2.22.0 of the gem, the client never renews an `ant auth login` sign-in.

*"The underscore in `send_(` is a typo to clean up."* It is the real method name. Ruby objects already have `Kernel#send`, and the SDK appends an underscore so that its own method does not shadow that one. Leave it in place wherever it appears in Managed Agents code.